**Apart from liking the writing style, what technical reasons did Circleback's team give for building on Claude?**

Circleback's founders pointed to large context windows, meaning the amount of text a model can take in at once, and superior instruction following. According to the Circleback team, quoted in Anthropic's case study, Claude's instruction following gave them the precision they needed for automated workflows. They also found that Claude's context windows and consistent performance made it ideal for the core functionality of their meeting intelligence product. These are the Circleback team's assessments, and at the time of the case study the company ran Claude Haiku 3.5 and Claude Sonnet 4 across its platform.